**Q: Which Akil tools should I look for if I'm researching NYC buildings and property in Claude?**

The tools of Akil — New York City, the Claude marketplace listing for NYC public records, are named with the prefix `akil_`. Those relating to buildings and property include:

- `akil_building_permits`
- `akil_building_violations`
- `akil_building_violation_record`
- `akil_acris_transactions`
- `akil_brownfield_sites`

Note that `akil_building_violations` and `akil_building_violation_record` are two separate tools with similar names. Akil's access to public records is read-only, and its listing recommends checking source references, reporting periods, coverage, and result limits before drawing conclusions from what you find.